**Keeping benchmark runs from borrowing each other's cache**

Omar is a performance engineer comparing response times for a Claude API feature that analyzes a large codebase. He wants every test run to begin cold, without reusing context that an earlier run already cached, or his comparison would be skewed.

The Claude Cookbook's speculative prompt caching example (May 15, 2025), which compares standard caching with warming the cache while a user types, solves this by placing the current timestamp at the start of the cached text. Its purpose is to prevent cache sharing across different runs. In Python:

```python
context_block = {
    "type": "text",
    "text": f"""
Current time: {datetime.datetime.now().strftime("%Y-%m-%d %H:%M:%S")}
Source to Analyze:
{source_code}""",
    "cache_control": {"type": "ephemeral"},
}
```

Within one run, Omar builds this message once and reuses it for both the warm-up request and the question.